An auto repair shop owner is short on time and would like twenty comeback emails sent tonight without reading them. Some might mention a free check-up, and he hasn't yet worked out whether his bays can absorb that.

The review-reputation skill in Anthropic's Small Business plugin does not send win-backs that way. Every win-back, meaning a message to a lapsed customer, is drafted for approval and sent one at a time. The owner approves two things: the message and the offer inside it.

The skill states the reason directly: "An offer that goes out before the owner has agreed to honor it turns a churn problem into a refund problem." Churn here means customers leaving. For the shop, Claude drafts the messages, the owner reviews each one and confirms whether the free check-up is something he will deliver, and only approved messages go out.